**Q: A colleague told me the Definely plugin for Claude has no way to look up precedent. True?**

That is mistaken. The Definely plugin, listed in the Claude marketplace as structured contract review tools for legal teams, includes five vault search tools, each with a name ending in or containing "in_vault":

- `find_precedent_in_vault`
- `find_similar_precedent_in_vault`
- `find_document_in_vault_by_name`
- `find_similar_items_in_vault`
- `find_items_by_name_in_vault`

The first two name precedent directly. Of the other three, one refers to finding a document by name, one to finding similar items and one to finding items by name. Together they make up five of the plugin's 20 listed tools.